**How often Claude Code can finish a step past the session limit**

At most once per weekly usage period on Pro, and potentially at every five-hour session limit on Max (while the weekly limit allows): that is how often Claude Code may keep going briefly to complete an in-progress step after the limit hits. This extra usage is the wrap-up allowance, which is still reaching accounts gradually. An Ultra account with a temporary limit follows the Max pattern until the limit is lifted. On a verified Ultra account, no five-hour limit exists, which leaves the allowance with nothing to apply to.